An attorney lining up several jargon-heavy agreements wants to see the main points fast and spot how the documents differ. Summaries that all share one layout serve both aims, and they improve overall comprehension of complicated legal wording. Claude can generate output like this, known as standardized summaries, when it is given a predetermined format to follow.